**403 on the usage report despite having Claude User**

*Sending messages works, yet `GET /v1/organizations/usage_report/messages` returns 403. I hold `roles/claude.user` on Claude Models on Google Cloud (Anthropic managed). Why?*

That route checks `usageAnalytics.list`, which `roles/claude.user` doesn't include. Usage and cost reporting rely on two permissions:

| Permission | Routes |
| --- | --- |
| `usageAnalytics.list` | `GET /v1/organizations/usage_report/messages`, `GET /v1/organizations/analytics/usage` |
| `costAnalytics.list` | `GET /v1/organizations/analytics/cost` |

Among the three predefined roles, just `roles/claude.admin` has them. Callers with User or Viewer can't read usage or cost reports, even though both permissions are read-only `list` permissions.